`secret_store.address` (`CMA_SECRET_STORE__ADDRESS`) is the `https://` URL of the Vault server, and a self-hosted Claude Managed Agents server requires it with `secret_store.type: hashicorp_vault`. Three related settings are optional. `secret_store.mount` is the path of the KV version 2 secrets engine, with default `secret`. `secret_store.namespace` is the Vault Enterprise namespace that holds the mount and the login method. `secret_store.ca_cert_file` is the path of a PEM file with the certificate authority that signed Vault's certificate.